**Sibling block or second message?**

After running your tools, you hold a list of `tool_result` blocks and also want to remind the executor model to consult its advisor model. You could place the reminder beside the results in one message or send it next as a second user message. On Claude Haiku 4.5 and Sonnet executors, the two shapes behaved equivalently when Anthropic tested them. Choose the second message: back-to-back user messages are valid, and the reminder stays clearly separate from what the tools returned. This is the recommended placement for the mid-conversation nudge of the Claude API's beta advisor tool.